**New here. With our Claude IP allowlist turned on, can I clear it out from my laptop at a café?**

Two rules of the IP allowlist Admin API (beta) stop that while the allowlist is on.

First, the request has to come from an address on the list. From anywhere else you get 403 `ip_not_in_allowed_range`. Send it from a listed address, or try again later if you just added the range that covers you.

Second, the new list can't be empty. An empty list returns 400 `ip_allowlist_cannot_remove_last_range`. Keep at least one range, or turn the allowlist off first. Turning it off happens in settings, done by someone who manages the allowlist, such as an admin or owner, because the API can't switch it on or off.